The `claude-code` Dev Container Feature, which installs the Claude Code CLI, can be used directly, without the Node.js feature, if the container already has Node.js installed. Examples include a container based on a Node.js image and one using nvm. Where nvm is pre-installed, the feature uses the existing Node.js installation. In these cases `devcontainer.json` needs only the Claude Code entry:

```json
"features": {
    "ghcr.io/anthropics/devcontainer-features/claude-code:1": {}
}
```